**Q: What does "state" mean on a Claude API telemetry destination, and who can change it?**

The state, typed as `TelemetryDestinationState`, says whether the destination receives deliveries. It is either enabled or disabled:

```
TelemetryDestinationState = TelemetryDestinationStateEnabled or TelemetryDestinationStateDisabled
```

A caller can set either state. The Claude API can change it too: in some cases it disables an enabled destination on its own. The `reason` of the disabled state tells you whether a caller or the API disabled the destination and, when the API did, why. Anthropic's OpenTelemetry export guide explains when the API disables a destination.